At the end of each working day, Tomás copies a short handoff note into his project folder by hand. He wants a Claude Code mod to save that note for him.

The mods API, handed to every hook as `$`, covers this with its `$.fs` namespace. It offers `read(path)`, `write(path, text)`, `exists(path)`, `stat(path)`, and `list(path)` for files and directories. This JavaScript hook answers a `/handoff` command that the mod registered at session start:

```javascript
on('command.run', { command: 'handoff' }, async ($, e) => {
  await $.fs.write('handoff.txt', e.args)
  return { text: 'Saved handoff.txt' }
})
```

Because `handoff.txt` is relative, it resolves against the session's working directory. When a hook is handling a subagent's event, a relative path resolves against that subagent's working directory instead. The same rule applies to relative paths in `$.process`.